**Q: I'm new to this. I opened the Claude Science desktop app on my Mac and nothing seemed to happen for ages. Was a window supposed to show up?**

A browser tab was supposed to appear, after a wait. On macOS, the Claude Science desktop app opens from the Dock or the **Applications** folder. The first launch takes a few minutes because the app sets up its runtime and its starter Python and R environments. It then opens a new tab in your default browser. When no tab appears, click **Claude Science** in the Dock.

This describes the old standalone app, which has closed: access ended on December 16, 2026 (January 8, 2027 for Enterprise), and Claude Science is now in Claude.